**We're about five months into an annual Claude Team subscription. If I apply the scientist discount now, do we stay on yearly billing?**

You won't. When an existing Claude Team plan is billed annually and you apply the Claude Team plan for scientists pricing partway through the annual term, the plan changes to monthly billing at the discounted rate. That rate is $0 per user per month for Standard seats and $15 per user per month for Premium seats, available to verified research groups for 12 months from sign-up. The money you prepaid for the remaining months isn't lost. The unused portion of the annual term becomes a credit on your workspace's billing account rather than a refund to your original payment method.